**`claude-for-msft-365-install/` and `scripts/`**

`claude-for-msft-365-install/` is a directory in the anthropics/financial-services repository that holds admin tooling for the Microsoft 365 add-in. It is separate from the repository's FSI (financial services industry) plugins. Another top-level directory, `scripts/`, includes these files:

```
deploy-managed-agent.sh
check.py
validate.py
orchestrate.py
sync-agent-skills.py
```

Both directories sit at the root of the repository, next to `plugins/` and `managed-agent-cookbooks/`.